**Tool search fits large libraries with narrow requests**

The tool search tool is a server-side tool of the Claude API that lets Claude discover tools dynamically from a large library. Its benefit is that the full set of tool definitions does not have to be loaded into the context window. It suits an application that owns many tools while any given request calls for just a few. Schemas that Claude discovers are appended to the request, which preserves the prompt cache.